A security architect works on a system where a breach would bring severe financial losses. Her agents already carry certificates, but she wants their secrets held somewhere stronger than software, and she wants evidence that an agent is untampered before it gets in.

Anthropic's guide "Zero Trust for AI Agents" describes this at its Advanced tier, the level for high-risk deployments or stringent regulatory requirements. For agent identity verification, the capability is hardware-backed identity with attestation, implemented in three ways:

- Store agent credentials in hardware security modules (HSMs) or trusted platform modules (TPMs).
- Implement remote attestation to verify agent integrity before granting access.
- Use confidential computing enclaves for sensitive operations.

The guide says hardware backing makes cryptographic identity stronger still, and Anthropic increasingly recommends it as the target state for any production system reachable from the internet.